**Asking Claude to clean up its own article**

To strip AI-authorship mentions, emojis and cringey phrasing from a technical article that Claude generated earlier, a developer can send the article back through the Claude API with these instructions:

```
Revise the article provided below. Follow these steps to rewrite the article: 1. Identify any location where the text identifies the author as an AI and remove them 2. Find and remove all emojis 3. Locate any cringey writing and replace it with text that would be written by a technical writer
```

A prompt like this serves as the second step of a chaining workflow, the pattern that splits work into sequential requests, here a drafting request followed by a revision request.